**Project and integration patterns in "Introduction to Model Context Protocol"**

The Claude Academy course "Introduction to Model Context Protocol" includes a hands-on project in which the learner implements a document management system using MCP. The project has tools for reading documents and for editing them. Beyond the project, the course examines practical integration patterns, including autocomplete functionality and context injection for AI conversations.